"RESEARCH NOTES — NOT LEGAL ADVICE" is the header that a non-lawyer sees, along with research-framed content, on outputs of /review, /amendment-history and /renewal-tracker in the commercial-legal plugin from anthropics/claude-for-legal. For a lawyer, the same outputs carry "PRIVILEGED & CONFIDENTIAL — ATTORNEY WORK PRODUCT" instead. Which work-product header appears depends on the role that the user selected during setup, in the plugin's cold-start interview.